**Claude Code `--continue`: chaining follow-up prompts**

The `--continue` flag turns separate `claude -p` calls into one scripted conversation with Claude Code. `-p` runs Claude Code non-interactively. The opening call has no extra flag, and each later call adds `--continue` so that its prompt goes to the most recent conversation:

```bash
# First request
claude -p "Review this codebase for performance issues"

# Continue the most recent conversation
claude -p "Now focus on the database queries" --continue
claude -p "Generate a summary of all issues found" --continue
```

Here a review is followed by a narrower look at database queries and then a summary.